**Writing the post-install checklist for our Claude Enterprise MCP tunnel. Our forward proxy decrypts everything. Is there a cleanup step I'd regret skipping?**

Yes: revoke the setup token once setup is done. A TLS-intercepting forward proxy that inspects all connections can read both of the tunnel's tokens, the setup token and the connect token, along with your tunnel hostnames.

The setup token matters even alone, because whoever holds it can add or revoke a certificate authority (CA) on the tunnel. Paired with the connect token it is worse, since a holder of both can impersonate the tunnel stack's own proxy, `mcp-proxy`. Put the revocation on the checklist directly after setup.